Someone without a law license who prepares a cease-and-desist letter is given a one-page brief to take into a conversation with an attorney. That brief comes ahead of the point at which the pre-delivery gate, the check preceding any final draft of the outgoing letter, is cleared. The arrangement for non-lawyer users is written into the `cease-desist` skill of the IP Counsel plugin (`ip-legal`) in Anthropic's GitHub repository `anthropics/claude-for-legal`.